Notifying a gap's owner in Anthropic's Regulatory Counsel plugin (`regulatory-legal`, in the claude-for-legal repository) follows a rule of per-send confirmation with no exceptions. That notification logic is kept in one reference skill alongside the reminder cadence, the consequential-action gate, the close and risk-accept modes, the status-report format and the detailed schema of the gap tracker. Since the short `/gaps` skill leaves these details there, it instructs Claude to load that reference, gap-surfacer, before any substantive work.